An IT generalist at a mid-sized publisher has a free afternoon and one nagging question: if someone broke in, would the logs even notice? Anthropic's post "Preparing your security program for AI-accelerated offense" points to Atomic Red Team, an open-source library of small, safe tests. Each test is mapped to a technique in MITRE ATT&CK, the standard vocabulary of attacker techniques that most detection tools already use. The method is to run a handful of the tests and then check which ones the existing logging actually detected. Anthropic describes this as a one-afternoon exercise that produces a concrete coverage map. By evening, the generalist would have a record of which tested techniques the publisher's logging caught and which passed unseen.